What a person plans to do with a diagram Claude drew inline determines how to keep it. For a static picture to paste into slides or notes, the choice is Copy as image. For a file in .svg or .html format, it is Download. To publish the result or continue iterating on it over time, Save as artifact turns it into an artifact. One of these steps is needed because custom visuals, in beta on Claude web and desktop, are ephemeral by default.